**How many agent processes do ten end customers need?**

Ten, if each customer's requests from the Claude Agent SDK or Claude Code are to be attributed to that customer's own user profile. These tools carry the customer's `uprof_` ID in a custom header, and a custom header holds for the entire process rather than for a single request. The header to add is `anthropic-user-profile-id`. Teams that reach Claude through Amazon Bedrock should skip this approach and speak to their account team.